**Q: Claude sometimes gives file paths with a trailing slash, so I fix them up in the tool call object. That same object goes back into history. Harmless?**

Not on Claude API models with preserved thinking, such as Claude Mythos 5.2 or Claude Haiku 5.5. There, a `thinking` block is valid only if the messages before it match what was recorded when it was produced, and your cleaned-up path changes those messages. Keep two versions. The normalized copy is fine for actually running the tool, while the history you send back must carry `tool_use.input` precisely as the API produced it, trailing slash included. Assistant text blocks follow the same rule: return them untrimmed. An altered block counts as an edit, which costs the reasoning after it or fails the request.